Marco, a platform engineer at a games studio, is filling in the team's maintenance calendar. The studio uses Claude Desktop on an LLM gateway, and he has heard that the local check guarding hands-off sessions is going away. He wonders whether it concerns only some customers, or whether overnight scheduled jobs are spared.

The check he means is Claude Code's built-in safety check for Auto mode, the mode in which a safety check reviews Claude's actions and blocks risky ones. It is temporary. It ends on February 16, 2027, at 10 AM Pacific Time, which is 18:00 UTC. The cutoff holds for all organizations, and it covers Code sessions, tasks, and scheduled tasks alike, so the overnight jobs are included. Marco should enter that date and time as the deadline for getting the model provider's review working through the gateway.